On a tool class, `@JsonClassDescription` supplies a description of when and how to use the tool; on one of the tool's parameters, `@JsonPropertyDescription` supplies a detailed description of that parameter. The Anthropic Java SDK adds both texts to the JSON schema for the tool. A tool class is a Java class registered through `addTool(...)` on the beta `MessageCreateParams` builder.

```java
import com.fasterxml.jackson.annotation.JsonClassDescription;
import com.fasterxml.jackson.annotation.JsonPropertyDescription;

@JsonClassDescription("Get the weather in a given location")
static class GetWeather {

    @JsonPropertyDescription("The city and state, e.g. San Francisco, CA")
    public String location;
}
```